**Q: Our docs contradict each other all the time. What should I tell Claude Tag so it handles that sensibly?**

A starting point is the starter instruction for the "Company brain" use case, where Claude answers internal questions in Slack, from the Claude Tag guide for startups (November 13, 2026):

```
@Claude remember for this channel: answer questions from our code, docs and past threads, and link your sources. If sources disagree, check the code, give the current answer, and flag the stale doc. If you aren't sure, say so and tag the owner. When a thread reaches a decision, record it in [docs location]. Anything going to a client needs a human check first.
```

Under it, conflicts are settled by checking the code, and uncertain questions go to the owner. Replace [docs location] with the place where decisions should be recorded. Client-bound material still requires a human check.